"Plugin source" and "marketplace source" name two separate objects in Claude Code's plugin marketplace system. A plugin source sits inside a plugin entry of `marketplace.json`, the file that defines a marketplace, and says where Claude Code fetches that one plugin from. A marketplace source is not part of a plugin entry: it says where Claude Code fetches the marketplace file itself.